Lucía wrote a chat transcript view for an event-planning tool. Her code read the message link once per turn and filed all later replies under that one user message, so when a turn moved on to a newer message, the answers landed under the wrong question. The link is `user_message_uuid`, a field in the Claude Agent SDK for TypeScript that ties a reply to a user message. Version 0.3.265 changed when it appears: it is set on the first reply after each change of the message a turn is answering, instead of on one reply frame per turn. On 0.3.265 or later, Lucía watches for `user_message_uuid` throughout the turn, and whenever a reply carries a new value, she starts grouping replies under that message.